Claude Tag, Anthropic's way of adding Claude to a Slack channel, has used channel-wide context to make one of four moves since its August 13, 2026 update. Claude replies inline when the answer is short, verifiable and something the channel doesn't already know. It starts deeper work in a thread when a message deserves real time. It routes the message to work it has in flight when the message adds to a workstream Claude already has open. It says nothing when nothing is called for.